**Request and response side by side: a Friday-evening agent**

Recurring work in Claude Managed Agents belongs in a scheduled deployment, a beta feature of the Deployments API (part of the Claude API) that starts an agent's sessions on a cron schedule. This is the request in the Python SDK, where `agent` and `environment` already exist:

```python
deployment = client.beta.deployments.create(
    name="Weekly compliance scan",
    agent=agent.id,
    environment_id=environment.id,
    initial_events=[
        {
            "type": "user.message",
            "content": [{"type": "text", "text": "Run the weekly compliance scan."}],
        },
    ],
    schedule={
        "type": "cron",
        "expression": "0 20 * * 5",
        "timezone": "America/New_York",
    },
)
```

An example response looks like this:

```json
{
  "id": "depl_01xyz",
  "status": "active",
  "paused_reason": null,
  "schedule": {
    "type": "cron",
    "expression": "0 20 * * 5",
    "timezone": "America/New_York",
    "last_run_at": null,
    "upcoming_runs_at": [
      "2026-05-09T00:00:00Z",
      "2026-05-16T00:00:00Z",
      "2026-05-23T00:00:00Z"
    ]
  }
}
```

Three schedule values come back unchanged: `type`, `expression` and `timezone`. The schedule also gains `last_run_at`, still `null`, and `upcoming_runs_at`, which holds the next fire times.

The timestamps may look wrong at first, because the request asked for 20:00 on Friday and the response shows midnight on Saturdays. They are written in UTC, and 20:00 in New York during May is 00:00 UTC the next day. The one-week spacing confirms the rest of the expression.

Treat these values as a check on the configuration. They state the exact schedule, while actual execution is jittered to spread load, by up to 15 percent of the interval between runs, with a 5-second minimum and a 9-minute maximum. For this weekly deployment, the 9-minute maximum is the bound that applies.